**Choosing a Claude for Legal plugin by role**

Anthropic's Claude for Legal (GitHub repository anthropics/claude-for-legal) pairs each legal role with a plugin to install and a first command to run. Find your role in one of the groups below.

**If you advise on data, contracts or deals**

| Role | Plugin | First command |
|---|---|---|
| Privacy lawyer / DPO | `privacy-legal` | `/privacy-legal:use-case-triage` |
| Commercial / contracts lawyer | `commercial-legal` | `/commercial-legal:review` |
| Corporate / M&A lawyer | `corporate-legal` | `/corporate-legal:diligence-issue-extraction` |

**If your work covers people, products or IP**

| Role | Plugin | First command |
|---|---|---|
| Employment lawyer / HR counsel | `employment-legal` | `/employment-legal:wage-hour-qa` |
| Product counsel | `product-legal` | `/product-legal:is-this-a-problem` |
| IP lawyer / patent agent | `ip-legal` | `/ip-legal:clearance` |

**If you handle disputes, regulation or AI governance**

| Role | Plugin | First command |
|---|---|---|
| Litigator (in-house or firm) | `litigation-legal` | `/litigation-legal:matter-intake` |
| Regulatory / compliance counsel | `regulatory-legal` | `/regulatory-legal:reg-feed-watcher` |
| AI governance lead | `ai-governance-legal` | `/ai-governance-legal:use-case-triage` |

**If you teach, study or work in legal ops**

| Role | Plugin | First command |
|---|---|---|
| Clinic supervisor (law school) | `legal-clinic` | `/legal-clinic:cold-start-interview` |
| Law student | `law-student` | `/law-student:cold-start-interview` |
| Legal ops / looking for skills | `legal-builder-hub` | `/legal-builder-hub:registry-browser` |

Two names repeat. Both `privacy-legal` and `ai-governance-legal` start with a command called `use-case-triage`, so the plugin prefix tells them apart. For `legal-clinic` and `law-student`, the listed first command is `cold-start-interview`, the setup interview, which the repository's QUICKSTART.md says to run before any other command in a plugin.